# Design Review: Adding an MCP Apps Interface to an MCP Server

A team submitted a plan to give its Model Context Protocol (MCP) server an interactive interface with MCP Apps, the extension defined in SEP-1865 (created 2025-11-21). The reviewer compared each statement in the plan with the design in that proposal.

**Plan: "The host will find the UI on its own once the resource exists."**
Reviewer: A step is missing. Discovery in MCP Apps goes through metadata, so the tool needs to reference its `ui://` UI resource in its metadata. That reference is what ties the interface to the tool.

**Plan: "We will pick whichever UI format suits us."**
Reviewer: The initial specification focuses on HTML, identified by this content type:

```
text/html;profile=mcp-app
```

Other formats were left for future extensions.

**Plan: "Sandboxing can be skipped for a simple interface."**
Reviewer: It cannot. The security model makes iframe sandboxing mandatory, and it pairs the sandbox with auditable communication between the UI and the host application.

**Plan: "Every MCP client will show the interface."**
Reviewer: That assumption is unsafe. MCP Apps is optional and backwards-compatible, and client and server have to negotiate it explicitly through MCP's extension capabilities mechanism.

**Plan: "SEP-1865 is Final, so it is our requirements document."**
Reviewer: Final status means the proposal is preserved as a historical record of the design as accepted. Protocol changes made after finalization do not appear in it. The team should take its authoritative requirements from the current MCP specification and its changelog.